A customer support chatbot or an educational AI tutor needs to respond interactively to the people who use it, and the Claude capability behind that kind of system is question answering. Personalizing a system calls for an understanding of sentiment and preferences, which comes from a second Claude capability, text analysis. Anthropic's Claude Cookbook guide on retrieval augmented generation, dated July 2, 2024, records this pair in its evaluation log as key capabilities for interactive and personalized systems.